**`null` does not count as omitted**

A request builder that writes `null` for unused fields will get a 400 from the Claude Messages API if it emits `system` or `tools` on a follow-up to a server-stored conversation. Both keys have to be absent from the body altogether. The follow-up holds just the messages that came after the last response, together with a pointer to that response's `id`:

```json
"thread": {"type": "continue", "previous_message_id": "<previous response id>"}
```

This is the continue request of a message thread, a beta feature that uses the header `message-threads-2026-08-12`.